The model generation decides how a Claude API request turns on thinking. For models older than the adaptive group, set the type to `"enabled"` and supply a `budget_tokens` value. For Opus 4.6 and later, Sonnet 4.6 and later, and Fable and Mythos 5/5.1/5.2, the type to choose is `"adaptive"`. In TypeScript the two forms look like this:

```typescript
// Older models (N is the token budget)
thinking: { type: "enabled", budget_tokens: N }

// Fable / Mythos 5/5.1/5.2, Opus 4.6+, Sonnet 4.6+
thinking: { type: "adaptive" }
```